Two settings named `ca_file` belong to the `oauth_exchange` supplier, which fetches short-lived model gateway tokens for a self-hosted Claude Managed Agents server. Each is optional, has no default, and takes the path of a PEM file of certificate authorities that the server trusts. The one under `inference.credentials.assertion.auth` covers the assertion callback. The one under `inference.credentials.exchange` covers the OAuth token endpoint.

```yaml
inference:
  credentials:
    assertion:
      auth:
        ca_file: /etc/cma/callback-ca.pem
    exchange:
      ca_file: /etc/cma/token-endpoint-ca.pem
```